A product engineer at a logistics firm has heard that Claude Managed Agents manages memory features natively, and he wonders whether that makes his MongoDB Atlas cluster redundant. Should shipment records and the agent's decisions move out of the database, or should he ignore the platform's memory altogether?

He doesn't have to choose. In the Claude Cookbook's MongoDB Atlas recipe for Managed Agents, MongoDB serves as the operational data store and retrieval engine. It is the system of record, and the developer's application controls it. That role is distinct from the memory features that Managed Agents manages natively on the platform, and the two are complementary.

Following that design, the engineer leaves his business records in Atlas, lets the agent search them through tools backed by his application's `pymongo` connection, and has the agent's decisions persisted in the same cluster.